A GoHighLevel user who wants an overview of the automations and workflows in a location, or a plain-language walk through one of them step by step, has a dedicated skill for that in the Workflow Builder for GoHighLevel plugin. The plugin is listed in the Claude marketplace, and the skill that produces both the list and the explanation is called explain-automations.